**A switch instead of a hand-edited list**

Tomás supports the desktops at an architecture studio and dislikes editing configuration values by hand, because one typo once cost him an afternoon. He has been asked to stop Claude from saving and reading its notes about users in Claude Desktop on third-party (3P).

He doesn't need to type anything into `disabledBuiltinTools`. Under **Capabilities** there is a **Memory** switch, and turning it off adds the `mcp__memory` entry to that key for him. The entry turns off memory, the Markdown notes Claude keeps about a user, for everyone.

The switch appears in two places: the Enterprise Admin Console and, in Claude Desktop 20.3155.0 or later, the in-app configuration window. Either way, the resulting entry works only in Claude Desktop 19.9903.0 or later, and older versions leave memory on.